Some well-known cases are read in competing ways, and a law student needs a warning when that applies to a case being briefed. For these famous-but-contested cases, the approach is to present the majority read and add `[VERIFY: check your casebook and professor's framing]`. That instruction to Claude is one of the confidence rules in `/law-student:case-brief`, a skill of the law-student plugin in Anthropic's anthropics/claude-for-legal repository on GitHub.